Before giving up an afternoon, a finance lecturer wants to know what he will actually have running when the exercise is over. The Research Desk workshop for Claude Managed Agents, in Anthropic's anthropics/cwc-workshops repository, names four results. The first is a head of research, an agent he can ask portfolio questions. The second is a pool of filing analysts, agents that read SEC filings and that the head dispatches on demand. The third is a memory store, shared storage that accumulates the desk's knowledge across runs. The fourth is a weekly memo that writes itself. He gets there through six acts of build-it-yourself work in the `research-desk/` folder, starting with a head of research that is only a system prompt.